**Using Claude's voice mode in noisy places**

On a busy street, in a crowded room, or next to other people's conversations, Claude may struggle to separate the user's voice from the background. Hands-free mode, the default in voice mode (spoken conversations with Claude), listens all the time and works best in quiet. A more reliable option in noise lets the user decide when Claude listens, by pressing and holding a button for as long as they speak and letting go at the end. That option is push-to-talk mode.